**Forcing one Claude Code plugin on or off for an organization**

An administrator who wants a specific plugin blocked at all scopes and hidden gives it the value `false` in managed settings, and `true` forces it on. No install follows if the plugin's marketplace is unregistered or disallowed by policy. The key is not exclusive to administrators, since any scope may carry it, but a managed value locks it. Its name is `enabledPlugins`.